**Using Claude on code without working in a terminal**

Someone who prefers to stay in an editor can choose VS Code or a JetBrains IDE. A person who wants a browser can open claude.ai/code, and one who wants a standalone application can use the desktop app. A team automating its CI/CD has GitHub Actions and GitLab as options. Each of these is a place where Claude Code is offered in addition to the terminal.